Summing last week's agent costs for a genealogy research site gave "187187187" instead of a total. The developer's code had added up the `amount` values from three sessions as they arrived, and those values are strings.

In Claude Managed Agents, a beta on the Claude API and Claude Platform on AWS, each session's `usage` field reports `list_cost`, the session's cumulative consumption priced at public list rates:

```json
"list_cost": {
  "amount": "187",
  "currency": "USD"
}
```

The `amount` is a whole number of cents held in a string, and `currency` is the currency code. The value above means $1.87, not $187. Convert each string to an integer before adding, then divide by 100 to display dollars. Three sessions at `"187"` come to 561 cents, or $5.61.